**Message threads pay off as turns accumulate**

A message thread (beta header `message-threads-2026-08-12`) is a conversation that the Claude Messages API keeps for a short while, letting each turn send only what is new. Its benefit shows in long multi-turn loops, such as an agent's tool loop or an extended chat. Without a thread, every turn uploads the full history, and the API validates and tokenizes all of it again. With one, request size stays small, and time to first token stays lower and steadier while the conversation gets longer.